**Settings file size limit in Claude Code**

A Claude Code settings file has a maximum size of 2 MiB. If the file is larger than that, Claude Code reports a command-line error that states the limit directly:

```text
Error: Settings file exceeds the 2MiB limit
```

The complaint in this message is about how large the file is, so the settings file has to fit within 2 MiB to avoid it.